# Troubleshooting: focus and code display in a Claude Code mod's pane

A Claude Code mod draws elements such as `Code`, `Input` and `Button` in a pane, which is a sidebar beside the transcript in a wide fullscreen terminal and a framed region above the prompt otherwise.

**Typing does not appear in the text field.** Check two things. The mod has to request keyboard focus for the pane when it opens it:

```javascript
await $.ui.open({ id: 'gallery', focus: true, closeOnEscape: true })
```

The `Input` also needs the focus itself before typed letters reach it. `Button`, `Input` and `Select` are the controls, and pressing Tab moves the focus among them, so another control may be holding it.

**It is unclear which button is active.** Look for the one drawn in inverse video. That is how a `Button` shows that it has the focus.

**A snippet has no syntax colors or line numbers.** If the user works in the VS Code extension, this is expected, because `Code` shows its `source` as plain text there.

**Colors differ between two users.** `Code` uses Claude Code's syntax colors, and each user's theme supplies them.

**The `@@` line of a diff is missing.** With `format: 'diff'`, Claude Code replaces that line with line numbers. Removed lines are red and added lines are green.

**Some words in a diff are shaded more strongly.** The stronger shade marks the words that changed, and it appears where a removed line and an added line are alike. The VS Code extension draws neither line numbers nor any diff shading.